**I keep mixing up the two Google options for Claude in Python. One is run by Google and one by Anthropic, I think? Which install goes with which?**

You have the split right. Claude Models on Google Cloud comes in a Google managed form and an Anthropic managed form, and the Anthropic Python SDK has one pip extra for each:

```bash
# Claude Models on Google Cloud (Google managed)
pip install "anthropic[vertex]"

# Claude Models on Google Cloud (Anthropic managed)
pip install "anthropic[google_cloud]"
```

The naming is easy to get backwards, because the extra with "google" in it, `google_cloud`, belongs to the Anthropic managed offering. The Google managed offering uses `vertex`. Find out who manages your deployment before editing your requirements.